A marketing agency's operations lead, Farah, has been asking teams by survey how often they give files to Claude. The answers are vague, and she'd like an actual count for the past quarter.

Claude Enterprise audit logs record each upload as a `file_uploaded` event. Its entity type is `file`, meaning a file uploaded to Claude, so the `entity_info` column describes the file with a `type`, a `uuid` and, when available, a `name`. The `file` entity has no metadata fields. The event was added on 2024-09-04.

Farah asks an Owner or Primary Owner to click "Export logs" in Organization settings > Data and Privacy. The export holds 180 days of logs, which covers her quarter, and counting `file_uploaded` rows by `created_at` gives her the numbers. The feature requires an Enterprise organization.